**Design note: many writers, one stored state**

The UI State and Components Specification proposes an architecture for the email agent in `anthropics/claude-agent-sdk-demos`, a Claude Agent SDK demo. Several kinds of code touch the same UI state, which is structured data addressed by a state ID such as `thread_visualizer`. This note describes what holds those parts together.

**A common interface.** Actions, listeners and components are meant to work together. `ActionContext`, `ListenerContext` and `ComponentContext`, the last of which serves a component's backend operations, all expose the same TypeScript object:

```typescript
uiState: {
  get<T>(stateId: string): Promise<T | null>;
  set<T>(stateId: string, data: T): Promise<void>;
};
```

In the email thread visualizer, a listener builds thread relationships, actions archive or mute a thread, and components draw a thread graph and a network of participants.

**Room to extend.** Users can add state types and components of their own with little effort. A new state type is a `UIStateTemplate` with an `id`, a `name`, an `initialState` and an optional `description`. A new component is a `ComponentTemplate` with a `stateId`.

**A record of changes.** Every state change is logged, which makes the system auditable. This matters when more than one handler writes to a state ID and a developer needs to review the changes that led to an unexpected value.

**One stored copy.** State is held in the database, so it persists from one session to the next.

**Immediate delivery.** Each change travels over WebSocket in real time to all clients that are connected. When a listener updates `thread_visualizer`, the thread graph re-renders automatically in every connected client.